A garden-planning app on Claude Opus 4.5 has a "how we chose these plants" panel that reads from the response's `thinking` block. The panel went blank on the day a teammate began seeding every reply with "Planting plan:". The logs show no errors.

That seed text is a prefill, an `assistant` message placed last in `messages`. On Claude 4.5 and earlier models, the Claude Messages API allows a prefill alongside extended thinking (`thinking.type` set to `enabled`) without raising an error. It treats thinking as off, though, so the response contains no `thinking` block for the panel to read.

The app can't have both in one request. To keep extended thinking, drop the prefill, end `messages` with a `user` message, and ask for the "Planting plan:" opening in the `system` field. A system prompt instruction doesn't guarantee how the response starts, so the code should check the text.